**What methods do I have to implement if my server declares the MCP skills extension? All of them?**

Two of the three are required. SEP-2640, the Model Context Protocol (MCP) Skills Extension created on 2026-04-23, defines these protocol methods for serving Agent Skills:

- `skills/list` enumerates the skills the server serves. Every server declaring the extension implements it.
- `skills/get` returns the entry for one skill, identified by URI. Every server declaring the extension implements this as well.
- `resources/directory/read` lists the direct children of a directory resource, and it is optional.

The rest of the extension runs on protocol surface that MCP already had. Because SEP-2640 preserves the design as accepted, verify these requirements against the current MCP specification and changelog.